**Q: Finished the main hook-development skill in plugin-dev. Where's the deeper material?**

The hook-development skill, which guides the creation of Claude Code plugin hooks in the plugin-dev plugin of anthropics/claude-plugins-official, points to three reference files for detailed patterns and advanced techniques:

- `references/patterns.md` collects common hook patterns, described as "8+ proven patterns".
- `references/migration.md` covers migrating from basic to advanced hooks.
- `references/advanced.md` covers advanced use cases and techniques.

Open `references/patterns.md` when you want an established pattern to start from, `references/migration.md` when you have basic hooks to upgrade, and `references/advanced.md` for advanced use cases.